Someone who submits Claude API requests for asynchronous processing on Monday morning will probably see them done within 1 hour, as most batches are, though the wait can stretch to a maximum of 24 hours. The clock for collecting the output starts at that Monday submission, not at completion, and runs for 29 days. These are the time figures of the Message Batches API.